# Kickoff Questions Before Scoping a Plugins API Project

A project lead planning plugin automation for Claude can settle four questions before assigning engineers.

**Is our organization eligible?**
The Plugins API serves Claude Enterprise organizations and no others. An organization on Claude Platform (the Claude Console) cannot use it. An organization with HIPAA readiness enabled is also excluded.

**Whose help do we need first?**
The primary owner's. That person creates an Enterprise Admin API key in claude.ai by opening **API** under **Organization settings** (https://claude.ai/admin-settings/api-access). The key needs `read:plugins`, `write:plugins`, or both scopes. The organization must be on a Claude Enterprise plan for any of this to work.

**Is this the right API for what stakeholders want?**
That depends on the request. The Plugins API handles management: taking inventory, publishing plugins and versions, choosing the version that members are served, controlling access, downloading files for review, and checking a Git marketplace before it is connected. A stakeholder who asks which plugins and skills members use, or how often, wants usage reporting, which comes from the Analytics APIs.

**How much surface is there to cover?**
The API has 18 endpoints, grouped into five resources:

- Plugins have five endpoints.
- Plugin versions have four.
- Installation settings, which control who can use an organization-owned plugin, have three.
- Shares, which record who a member has shared their own plugin with, have one.
- Plugin marketplaces have five.

A publishing project draws on the first two groups, while an access review draws on installation settings and shares.